If your network routes its outbound traffic through an HTTP forward proxy, an MCP tunnel in Claude Enterprise can still reach Anthropic, and TLS interception on that proxy doesn't rule it out. Two stack components are able to make their connections this way: the tunnel client and the setup component. Don't confuse the network's forward proxy with the proxy that is part of the stack itself, which is named `mcp-proxy`.